**Q: Skill upload refused in the Claude for Government Plugins card. The file has old Mac line endings. Related?**

Yes, those line endings are refused. Release 2026.11.24.1 added skill uploads to the **Plugins** card, so that an administrator can add one skill from a `.skill` file or from a zip of the skill's folder. A breaking change in release 2026.12.02.1 then made the card refuse more files in a skill that you add on its own: files with more kinds of invisible text, and files with a carriage return that has no line feed after it, as in old Mac line endings. Fix the line endings, check for invisible text, and upload again. Skills added before that change stayed as they were.